Personal data processed with no Data Processing Agreement/Addendum (DPA) in place heads a list of five frequent data protection gaps in contracts. The remaining four are deletion provisions that are inadequate, international data movement without cross-border transfer protections, a breach notification period that runs longer than regulations require, and sub-processors given blanket authorization with no notification. Claude is pointed to these issues by the legal plugin's `/review-contract` skill, which Anthropic publishes in the knowledge-work-plugins repository on GitHub.